The first message of a new chat is what determines the routing in Claude Enterprise's beta model router. From that opening message, the router chooses an effort level and picks Claude Opus 5.5, Claude Sonnet 5.5, or Claude Haiku 5.5. A member who prefers a different model can change it whenever they like. This behavior applies when the option named Auto is selected in the model picker.